**Q: I've had `desktop-themes` installed for a while. I assume I can add Theme examples next to it and my old picks will come along?**

No on both counts. `desktop-themes` is the name under which an earlier copy of Anthropic's Theme examples plugin was installed, and you need to turn that copy off first. The two ask for the same two command names. The themes you chose under `desktop-themes` do not carry over, so you will have to pick them again. As for its purpose, Theme examples is an example of what a plugin can do with the backdrop of the Claude Code desktop window, and you are invited to read it, copy it and change it.